The cowork-plugin-customizer skill, in Anthropic's knowledge-work-plugins repository, works with plugin templates in which a `~~` prefix marks a placeholder. Each placeholder is a customization point that needs to be replaced with a real value. The skill's examples are `~~Jira` → `Asana` and `~~your-team-channel` → `#engineering`. To find the placeholders, it searches the plugin's Markdown and JSON files:

```
grep -rn '~~\w' /path/to/plugin --include='*.md' --include='*.json'
```